To avoid being asked at the next intake which CRM is the book of record, an advisor can open Settings → General → Instructions for Claude and paste this line: "For new prospects, treat [CRM] as the book of record. Don't ask me to choose again." The pasting is the advisor's job, as Claude cannot write to those settings and must not offer or claim to have done so. Claude suggests this step after the advisor names the CRM, as directed by the prospect-intake skill in Anthropic's Claude for Financial Advisors plugin.